**Writing a runbook for gateway changes. Anything on the agent side that needs a check when a target gets added, swapped or edited?**

Add a step that compares tool names. In Claude Managed Agents on Amazon Bedrock (beta), an entry in an MCP toolset's `configs` takes effect only when it carries the tool's exact name from the AgentCore Gateway's tool list. Those names have the form `<target>___<tool>`, where the target is what sits behind the gateway, so they depend on both the target and the tool.

Whenever the gateway's targets or tools change, check every entry against the gateway's tool list again. Nothing warns you about a stale name: no error is raised, the entry still appears on the agent, and the tool follows the toolset's `default_config` in place of the entry's settings.